**If I upgrade my MCP SDK and it now supports some extension, will that extension just switch on?**

It must not. SEP-2133, the Model Context Protocol extensions proposal created 2025-01-21 (status Final), says that any extension an SDK implements MUST be disabled by default and require explicit opt-in. An extension is an optional addition to the specification that defines capabilities beyond the core protocol.

SDKs MAY implement extensions, so support is optional and yours may not include the one you want. Look in the SDK's documentation, which SHOULD list the extensions it supports. SEP-2133 preserves the design as accepted, and the current MCP specification is authoritative for changes made afterward.